**Q: Which Ruby versions does CI use for anthropic-sdk-ruby?**

It depends on the job. According to CONTRIBUTING.md in anthropics/anthropic-sdk-ruby, the repository for the Anthropic SDK for Ruby, GitHub CI runs the tests on the newest Ruby 3.2 release. Linting happens on Ruby 3.4, and the formatting check runs on Ruby 3.4.9 specifically. For comparison, the README lists the library's requirement as Ruby 3.2.0+, and the guide notes that the local `./scripts/lint` script works on the version in the `.ruby-version` file, the oldest Ruby that the library supports.